**Developer → Configure Third-Party Inference…** opens the in-app window where an administrator builds a Claude Desktop configuration for MDM deployment. To reach it, install Claude Desktop on an admin workstation, launch the app, and remain on the login screen. Do not sign in or create an Anthropic account. First choose **Help → Troubleshooting → Enable Developer Mode**, then the Developer menu item. On macOS these menus are in the menu bar; on Windows and Linux they are in the application menu ☰ in the top-left of the login screen.